The Zoom plugin, kept under `partner-built/zoom-plugin` in Anthropic's knowledge-work-plugins GitHub repository, is a Claude plugin for planning, building and debugging Zoom integrations. Its notes on the Zoom Meeting SDK React Native wrapper list two token types. One is `jwtToken`, which is passed to `initSDK`. The other is `zoomAccessToken`, which is passed to `startMeeting`. Each token is tied to its own call:

```
initSDK(jwtToken)
startMeeting(zoomAccessToken=ZAK, meetingNumber)
```

Here ZAK is the kind of token that `zoomAccessToken` holds.